# Design note: who handles each credential in an MCP tunnel

Automation changes who performs each credential step in an MCP tunnel, but it leaves some duties with you. This note covers MCP tunnels on Claude Platform, which are in research preview.

**The boundary.** A deployment has a Claude Console side (creating the tunnel, registering a CA certificate, retrieving the tunnel token, attaching upstream MCP servers to an agent) and a network side, where the tunnel stack runs under Helm or Docker Compose. Two of the Console tasks, the token and the certificate, can be done by a person or handed to the stack.

**Handing them to the stack.** This is programmatic access, the recommended mode. Using Workload Identity Federation, the stack turns your identity provider's credentials into short-lived API tokens and pulls the tunnel token from the Tunnels API. It creates the CA and the server certificate locally and registers only the CA's public certificate with Anthropic; the private key stays in your environment. The price of entry is permission to manage federation rules, a registered OIDC issuer, and a federation rule scoped to `workspace:manage_tunnels`.

**Doing them yourself.** In the manual mode an operator fetches the token once the tunnel exists, produces a CA certificate, registers it, and loads the token and server certificate into the stack as secrets. It is fully supported for both Helm and Docker Compose.

| Step | Programmatic | Manual |
| --- | --- | --- |
| Obtain tunnel token | Stack | You |
| Generate CA certificate | Stack | You |
| Register CA certificate | Stack | You |

**What programmatic access doesn't take over.** Securing the private keys is still your job, and so is renewing the server certificate ahead of its expiry date. Assign an owner for each.